**Q: One of my MCP tools creates a ticket, then calls a backend that sometimes denies access. Should I pass that denial up as `403`? The caller is a self-hosted Claude Managed Agents deployment.**

Don't pass it up as a status. By that point the tool has started, and every failure after the start should be reported as a tool error, not as a `401` or `403` answer. If you answer with one of those statuses, the deployment can send the same request again. The tool then runs twice, and in your case the ticket step would repeat.

Reserve `401` (missing or invalid token) and `403` (missing scope) for the token check that your MCP server makes before it acts on the request.